A chemistry lab's onboarding board has a column titled "Waiting to join Claude", but it fills up with people who joined months ago. The developer calls the Admin API's `GET /v1/organizations/invites` with no filter, and for a Claude Enterprise organization that returns invites in all three states: `pending`, `accepted` and `expired`, most recent first.

The `statuses[]` query parameter narrows the list. For the waiting column, one value is enough:

```
GET https://api.anthropic.com/v1/organizations/invites?statuses[]=pending
```

To request several states, the parameter is repeated once per state. A "Not joined" column that also shows lapsed invitations would use:

```
GET https://api.anthropic.com/v1/organizations/invites?statuses[]=pending&statuses[]=expired
```

Both requests need an Enterprise Admin API key with the `read:members` scope. Because results arrive newest first, the latest invitations already sit at the top of each column.